**Incident walkthrough: a crash, partial coverage, and a paused agent**

This scenario follows an on-call engineer for a self-hosted Claude Managed Agents server on Kubernetes. The server runs risk detection, which reviews sessions in checks and can pause agents automatically under a rule.

The server crashes during a check, and afterward that check appears to run forever. The engineer holds off on another restart and searches the log first:

```bash
kubectl -n cma-server logs -l anthropic.com/role=server --tail=-1 --prefix
```

The output includes `waits for an open run`. A check interrupted by a crash blocks new checks, and it clears 20 hours after it started. Switching risk detection off and back on wouldn't clear it, so the engineer waits.

The next check completes, but the page reads **Last checked 6 of 9 sessions**. The console gives only that count. To learn which three sessions were missed, the engineer searches the log for four strings whose lines name the sessions: `call failed`, `no usable reply`, `session not reviewed`, and `session left out`. A session can be left out because it's too large or because the check reached a limit. A gap that keeps growing suggests another possibility, which is that the server lost access to the model. When checks fail repeatedly, the `status` value on `call failed` lines gives the inference provider's answer, and the engineer should confirm both the provider's requirements and the inference credential's ability to call `claude-haiku-5-5`.

One agent that risk detection had paused is resumed by an administrator and later turns up paused again. This is expected: the agent still meets the automatic pause rule, so the next check can pause it once more.